Guidance for a music-arranging assistant has been running long. A fast model scores songs for school bands, and the stronger model it consults writes more than needed. The developer's workaround is a plea for brevity in the system prompt.

A hard limit exists. On the advisor tool (Messages API, beta header `advisor-tool-2026-03-01`), where an executor model consults an advisor model, the tool definition takes its own `max_tokens`:

```json
{
  "type": "advisor_20260301",
  "name": "advisor",
  "model": "claude-opus-5-6",
  "max_tokens": 2048
}
```

The value caps the advisor's total output per call, counting thinking and text together, and cannot be lower than 1024. Setting it has a second effect: both result variants, plaintext `advisor_result` and encrypted `advisor_redacted_result`, then include a `stop_reason` field. With no `max_tokens` on the tool definition, that field is left out. Managed Agents does not offer this option for its advisor.